**I counted 11 tools on the Zomato MCP server for Claude. Is that the full list, and what are the exact names?**

Your count matches: Zomato's Claude marketplace listing shows 11 tools. Grouped here by what their names suggest, three concern the cart: `create_cart`, `checkout_cart` and `get_cart_offers`. Three concern restaurants and menus: `get_restaurants_for_keyword`, `get_restaurant_menu_by_categories` and `get_menu_items_listing`. Orders account for two more, `get_order_history` and `get_order_tracking_info`. The remaining three refer to the user: `get_saved_addresses_for_user`, `bind_user_number` and `bind_user_number_verify_code`. The grouping is only a reading aid, since the Zomato listing presents all 11 names in a single list under "Tools."